Before switching a greenhouse-control agent to another model, a horticulture developer wants to know the fixed input cost of giving Claude a mouse, a keyboard and screenshots. The agent declares the computer use tool with one entry in `tools`:

```json
{
  "type": "computer_toolset_20260801"
}
```

With its default members (the individual tools such as `screenshot`, `left_click` and `type`), this toolset adds about 4,500 input tokens to a request. The overhead is about 4,590 tokens on Claude Sonnet 5 and about 4,520 on the other supported models, so moving away from Claude Sonnet 5 changes it by only about 70 tokens. Those tokens pay for the member tool definitions and the tool use system prompt.

Billing follows standard tool use pricing on Claude Platform. Screenshot images and tool results sent back to Claude are counted on top of this overhead.